**When should I stop reading a session's event stream?**

*Idle means done, right? I break on every idle event.*

Not every one. In Claude Managed Agents, check the stop reason on `session.status_idle`. When `event.stop_reason.type` is `requires_action`, the session has paused for a tool call, so the loop should continue. With any other stop reason, leave the loop. A `session.status_terminated` event always ends it.

In Python, with `stream` opened by `client.beta.sessions.events.stream(session_id)`:

```python
for event in stream:
    match event.type:
        case "session.status_idle":
            if event.stop_reason.type != "requires_action":
                break
        case "session.status_terminated":
            break
```

Breaking on a `requires_action` idle event would leave the stream while the turn is still waiting on that tool call.